Content nobody vetted can sway a client's decision and become a liability in a way that a vetted provider's content does not, and web results are often wrong or short on context. That is the argument Anthropic's Claude for Financial Advisors plugin gives for a strict rule on review prep: only the skill's named systems and the advisor's own material feed the document. Claude may not, acting on its own initiative, supplement or verify it with search results, fetched pages, or articles, analyst notes and studies it remembers. The rule is written into the `pre-meeting` skill.